**Here's my worry: method and path limits on a Claude Tag custom connector get set after saving, so channels could use the wide-open credential for a bit. Any way around that window?**

Use a bundle and mind the order of steps. In Claude Tag, a connector placed in a bundle applies in the places where the bundle applies, so you can do the narrowing before the bundle has any places.

1. Create a new bundle and add the custom connector to it.
2. Under **What's in it**, open the menu on the connector's row, select **Edit**, and narrow the credential.
3. Add the bundle's places last.

Done in this sequence, the credential is already restricted before any channel can use it.